**Counting rules for `start_block_index` and `end_block_index`**

`start_block_index` counts from 0, and `end_block_index` is exclusive, meaning it names the position just past the last cited block. Both fields belong to `content_block_location` citations, which the Claude API produces for custom content documents (documents given as a list of content blocks). A citation covering nothing but the opening block looks like this:

```json
{ "start_block_index": 0, "end_block_index": 1 }
```

Block 0 is cited there, and block 1 is not.